**Gmail attachments in Claude: comparing the plans**

Five Claude plans support working with Gmail attachments: Pro, Max, Ultra, Team, and Enterprise. On each of them, Claude uses the Gmail connector (the link between Claude and a user's Gmail) to download a file attached to one of the user's emails, for example a PDF or an Office file, and then reads the file or works with it. The plans differ in one setup step.

| Plan | Gmail attachments supported | Owner or Primary Owner enables the connector first |
|---|---|---|
| Pro | Yes | Not a listed step |
| Max | Yes | Not a listed step |
| Ultra | Yes | Not a listed step |
| Team | Yes | Required |
| Enterprise | Yes | Required |

Consider two people who each received a document by email. The first is on Max. She connects Gmail on Claude's Connectors page and asks about the attachment, with code execution and file creation turned on because she is using chat. The second is on Enterprise. His own steps match hers, but they come after an Owner or Primary Owner has enabled the Gmail connector.

A "Yes" in the table describes the plan, and an organization can still lack the feature. Not every organization can open attachments. Opening them is also unavailable when the organization has blocked reading email or has set reading email to need approval. The Enterprise user in the example therefore depends on his organization's email-reading setting as well as on the Owner's or Primary Owner's step.